`client.beta.memory_stores.memories.update` supports three kinds of change to a memory: its `content` alone, its `path` alone, or both together. A memory is one text file in a Claude Managed Agents memory store (public beta). This Python SDK call, where `mem` is an existing memory in `store`, does both at once:

```python
client.beta.memory_stores.memories.update(
    mem.id,
    memory_store_id=store.id,
    path="/style/indentation.md",
    content="Always use 2-space indentation.",
)
```

When the new `path` is already occupied, the API returns `409 memory_path_conflict_error`.